# Worked Example: One Request in a Redesigned Claude Code Project

The following illustration traces a single request through Claude Code's redesigned projects, which Anthropic put into beta on September 17, 2026. The developer and her task are hypothetical; the behavior of the project follows Anthropic's description.

A developer with beta access opens a project and writes out what she needs: three related changes to her codebase. Describing the job is her part. Managing it falls to Claude.

Claude starts by scoping her request. It then runs parallel threads, which are lines of work that go on simultaneously. Anthropic's announcement showed a project with three threads working at once, beside the Code sidebar with Projects selected.

Within her project, the threads do concrete engineering tasks. They open pull requests, and they run her tests.

All of them share one project memory. Each thread writes to that memory and also reads from it, so the thread handling her first change contributes to the same store that the other threads draw on.

Partway through, she closes her laptop and goes out. The project carries on without her, and when she wants to steer it, she does so from her phone.

As the threads return their output, Claude reviews what comes back. The last of the four steps is assembly, in which Claude combines the threads' work into the result she asked for.